`ScopeID` is the parameter of `client.Beta.Files.List` in the C# SDK that selects the files of a Claude Managed Agents session (beta). Set to the session's ID, it lists what the agent wrote to `/mnt/session/outputs/`. It needs `Betas = ["managed-agents-2026-04-01"]` in the same request. `Paginate()` then iterates over the results:

```csharp
var files = await client.Beta.Files.List(new() { ScopeID = session.ID, Betas = ["managed-agents-2026-04-01"] });
await foreach (var file in files.Paginate())
    Console.WriteLine($"{file.ID} {file.Filename}");
```